**How MCP Inspector CLI catalog methods store secrets**

The `servers/add`, `servers/edit` and `servers/remove` methods of the MCP Inspector CLI run through the same code as the server list in the Inspector's web client. As a result, `env` values and client secrets written from the command line land in the Inspector's secret store exactly as they would from the UI. In the command below, the value of `API_KEY` goes to the secret store. If that store is in-memory, a write supplying `-e` values is refused.

```bash
mcp-inspector --cli node build/index.js -e API_KEY=secret --method servers/add --server my-server
```